**Listing which files a run touched**

A smart-home hub builder has Claude adjust automation settings files. After each run, the app should print lines such as "opened config.json" or "replaced text in config.json".

Claude's code execution tool exposes this through its file operation blocks. Each one is a `server_tool_use` block whose `name` is `text_editor_code_execution`, followed by a `text_editor_code_execution_tool_result` block. The call's `input.command` identifies the action and determines the other inputs:

| `command` | Other inputs |
| --- | --- |
| `view` | `path` |
| `create` | `path`, `file_text` |
| `str_replace` | `path`, `old_str`, `new_str` |

An edit call looks like this:

```json
{
  "type": "server_tool_use",
  "id": "srvtoolu_01E6F7G8H9I0J1K2L3M4N5O6",
  "name": "text_editor_code_execution",
  "input": {
    "command": "str_replace",
    "path": "config.json",
    "old_str": "\"debug\": true",
    "new_str": "\"debug\": false"
  }
}
```

The app can combine `command` and `path` for each line. Shell commands arrive separately under the name `bash_code_execution`.